**Built a skill with build-agent, but it needs a system that isn't hooked up to Claude. What now?**

Once the build-agent skill in Anthropic's Small Business plugin finishes, you have a named skill that you can trigger or put on a schedule. If that new skill hit a tool that isn't connected, the natural next step that build-agent names is the request "connect to my ERP", which corresponds to the `build-connector` skill. According to build-agent's instructions, `build-connector` turns the missing system into a working source. This follow-up is tied to that condition: it applies when the newly built skill ran into an unconnected tool.